Staging for a parcel-locker company's support agents lives on Docker Compose, while production lives on Kubernetes. The platform engineer hoped to copy one set of cloud variables into both places when pointing the self-hosted Claude Managed Agents server at a cloud provider such as Amazon Bedrock, Claude Models on Google Cloud (Google managed), or Microsoft Foundry.

The two installs take a cloud credential differently. On Docker Compose, each variable and each file that the credential needs has to be passed to the server. On Kubernetes, the server chart passes no AWS, Google Cloud, or Azure variables, so the route there is the cloud's workload identity, attached through a service account. The engineer therefore keeps two procedures: pass variables and files in staging, and set up workload identity in production.